`start_as_current_span` provides the outer span when you connect Claude API spans to your traces with the Anthropic Python SDK. Set up SDK tracing first, then make the call inside the block. Your span contains the SDK span, and the SDK span contains the API span. Route all three to one observability platform so it can show a single trace. Clients other than the SDK copy the current span's trace context into the request headers instead. Here `client` and `session` already exist:

```python
from opentelemetry import trace

tracer = trace.get_tracer("my-service")

with tracer.start_as_current_span("summarize_issues"):
    client.beta.sessions.events.send(
        session.id,
        events=[
            {
                "type": "user.message",
                "content": [{"type": "text", "text": "Summarize the open issues"}],
            },
        ],
    )
```